A Client ID Metadata Document, the JSON metadata at the HTTPS URL that a client uses as its identifier, asks one thing of the client under SEP-991, the Model Context Protocol (MCP) proposal created 2025-07-07: host the document. The client needs no pre-coordination and does not have to know about servers in advance. Trust flows from the client's domain rather than from a prior registration.